A team whose code lives on GitHub Enterprise can list it in a Claude Tag Bundle for write access only, since the read-only list doesn't take entries for such a host. Writing `github.com` in the host position isn't valid, because github.com repositories use `owner/repo` or `owner/*`. For a single repository on the Enterprise host, the form is `host/owner/repo`. For everything the GitHub App reaches in an organization there, it is `host/owner/*`. These forms belong to the beta Claude Tag API, available to Claude Enterprise organizations only.